**I keep clicking approve every time Claude Desktop drafts an email through the local Microsoft 365 connector. Can I approve it just once?**

Yes, in Claude Desktop 20.12914.0 or later, you can approve most of the connector's write tools, including `outlook_create_draft`, for more than one call. Eleven tools are excluded from lasting approvals: `outlook_delete_event`, `outlook_respond_to_event`, `outlook_set_vacation`, and the eight send tools (`outlook_send_mail`, `outlook_send_draft`, `outlook_forward_mail`, `outlook_create_event`, `outlook_update_event`, `teams_send_chat_message`, `teams_send_channel_message`, and `teams_reply_channel_message`).

Be selective about which tools you approve this way. Once a lasting approval is in place, text that Claude reads, such as an email, can lead Claude to use that tool again with nobody asked.